**Expected audience and a blank rule audience**

**Expected audience** is the value shown on a Linked billing app's **Client authentication** tab in the Claude Console; client assertions, the short-lived JWTs your back end sends to `auth.claude.com`, must carry exactly that value in `aud`. The operator service account's federation rule, used for calling the Claude API, has an audience field too. Leave that field blank and the rule's audience usually differs from **Expected audience**, which means your back end needs two JWTs. Linked billing is in beta on Claude Platform.